How many database connections should be allowed before self-hosted Claude Managed Agents servers stop using PgBouncer in transaction mode? The count is per server and depends on the platform: Kubernetes calls for 58 and Docker Compose calls for 29. Two servers on Kubernetes would therefore need 116. The allowance applies both in the database and in any pool. Set it first, and only then make the pre-upgrade switch for release 0.20.0, which is either to a direct database connection or to PgBouncer's session mode.